# Checklist: Matching the Conditions of Anthropic's Defect-Search Runs on Claude Managed Agents

Before comparing your own large-corpus results with Anthropic's internal defect-search benchmark, confirm that each condition below lines up.

1. **Workload size.** The benchmark targets work that cannot fit in one context window. Its corpus holds roughly 22 million tokens from 14 public Python package sources, divided into 201 parts.
2. **Grading.** There are 130 planted defects, and grading is deterministic. Reported numbers are mean F1 and mean cost per run over ten runs per configuration.
3. **Orchestration type.** Runs with subagents used multiagent orchestration of the `multiagent_20261001` type. An orchestrator is the agent that delegates; a subagent is the agent it calls.
4. **Orchestrator.** It was Claude Fable 5.2, Claude Fable 5.1, or Claude Opus 5.5, always at `high` effort.
5. **Subagent calls.** One predefined agent served as the subagent, invoked once for each part with as many as 25 running at a time. Inline agents and dynamic workflows were switched off.
6. **Subagent effort.** Subagents kept their model's default: `high` on Claude Sonnet 5.5 and `medium` on Claude Haiku 5.5.
7. **Thinking.** It stayed at the platform default, which is on, and the model picked when to think.
8. **Final step.** One more session, with no subagents, assembled the findings.
9. **Cost basis.** The list cost of the sessions has two components: tokens, priced with prompt caching, and session runtime.
10. **Cache duration.** Writes to the 1-hour cache are priced above 5-minute cache writes. Five Claude Opus 5.5 runs at `high` ran partly with the 1-hour duration, so they were priced from token counts at 5-minute cache prices instead.